`seedance-2.0-i2v` has a misleading name, according to the `quickdesign` skill for Claude. The "i2v" stands for image-to-video, but `seedance-2.0-r2v` (reference-to-video) also accepts a single-image-to-video flow when Claude passes one `--reference-image`. For that reason the skill keeps R2V as the default even when animating one still image with no speech and no need for several references. In its view i2v adds nothing and forfeits primitives that a later iteration of the task may need.